**Q: I've been pasting one sample summary into my prompt so Claude can see what I want. One is enough, right?**

Add at least one more. The Claude Cookbook guide "Summarization with Claude" (August 2024) lists "use at least 2 examples" among its best practices for prompting Claude to summarize, so a single sample falls short of the recommended minimum. Prompting with several examples is called multi-shot prompting. The guide, which focuses on legal documents, found multi-shot summarization to be a really good first attempt. It also suggests incorporating multi-shot examples alongside more advanced techniques to improve performance further, so keep your examples in the prompt when you add other methods.